# Worked Example: What Prompt Cache Reads Cost a Coding Agent

A long-running coding agent rereads the same repository on most turns, so prompt cache reads dominate its input. In one month it uses 200 million tokens (MTok) of cache reads, 10 MTok of uncached input and 4 MTok of output.

Claude Opus 5.6 is designed for long-running agentic coding and knowledge work, and it is the recommended starting point for most workloads. Claude Fable 5.2 is for demanding reasoning and long-horizon agentic work, or for cases where evals on Claude Opus 5.6 at higher effort still fall short. The team prices both, assuming equal token counts.

A cache read costs a percentage of the base input price, and the percentage depends on the model. It is 2.5% on Claude Fable 5.2 and Claude Fable 5.1, and 5% on Claude Opus 5.6, Claude Opus 5.5, Claude Sonnet 5.6 and Claude Sonnet 5.5. Other models charge 10%.

| Item | Claude Opus 5.6 | Claude Fable 5.2 |
| :-- | :-- | :-- |
| Base input / output per MTok | $4 / $20 | $8 / $40 |
| Cache read per MTok | $0.20 | $0.20 |
| 200 MTok cache reads | $40 | $40 |
| 10 MTok uncached input | $40 | $80 |
| 4 MTok output | $80 | $160 |
| Total | $160 | $280 |

Applying a flat 10% would have put the cache reads at $80 and $160, which overstates both. These totals use base prices and leave out cache writes, long-context pricing and per-platform pricing.

An organization that uses zero data retention should check the data retention requirements before choosing either Claude Opus 5.6 or Claude Fable 5.2.